**Thinking volume and visible length have separate controls**

How much a model reasons and how much text the user sees are adjusted in different ways on Claude Opus 5. Thinking volume responds to the effort parameter. Visible length responds to explicit instructions in the prompt, and a lower effort setting cannot be counted on to trim it. The distinction matters because Claude Opus 5 writes longer user-facing replies by default than earlier Opus models did.